**Q: Coming from SQL, I assume `SELECT * FROM Account` works in Salesforce SOQL?**

It doesn't, because SOQL has no `*` in field lists. The closest tools are `FIELDS(ALL)`, `FIELDS(CUSTOM)` and `FIELDS(STANDARD)`, each of which expands to a group of fields.

`FIELDS(ALL)` and `FIELDS(CUSTOM)` require the result set to be bounded to 200 rows or fewer, either with `LIMIT 200` or with an `Id IN (...)` list. `FIELDS(STANDARD)` has no such cap.

```
SELECT FIELDS(ALL) FROM Account LIMIT 200
```

The Salesforce API reference in the salesforce plugin of Anthropic's claude-tag-plugins repository marks these expansions as for exploration only.